Before going on leave, a crossword publisher's engineer handed over an Anthropic-hosted agent that checks clue drafts. The colleague covering for her wants to know whether it is set up safely, but he has promised not to alter its configuration.

The agent runs on Claude Managed Agents (beta), Anthropic's hosted surface for server-managed stateful agents. The `claude-api` skill offers a security guide check for such agents. It compares an agent's settings against the "Secure your Managed Agents deployment" guide, and it is read-only, so the settings stay as they are and his promise holds.

He runs it in Claude Code:

```text
/claude-api managed-agents-secure
```

Where he runs it matters: this subcommand is part of the `claude-api` skill as bundled with Claude Code.